A site reliability engineer reviewing an agent deployment raises a worry: if the same job for an active conversation arrives twice, will the server start two containers for it?

In the self-hosted sandbox of the MongoDB Atlas cookbook for Claude Managed Agents (anthropics/claude-cookbooks), it will not. The host poller, `ant beta:worker poll`, invokes `on-work.sh` once per work item, and that script is idempotent: a duplicate work item for a session that is already live is a no-op.

For a new item, the script proceeds in three steps. It reads the variables the poller sets: `ANTHROPIC_WORK_ID`, `ANTHROPIC_ENVIRONMENT_ID`, `ANTHROPIC_SESSION_ID` and `ANTHROPIC_ENVIRONMENT_KEY`. It drains the work JSON that arrives on stdin. Then it `exec`s a per-session Docker container in the foreground, with `--rm` so that the container is removed after it exits.